**If I set `OTEL_LOG_TOOL_DETAILS=0`, Claude Code's telemetry drops all MCP server and tool names, right?**

Not all of them. Some span attributes, `tool_name` among them, carry MCP server and tool names whatever this variable says. What `0` does is hide third-party plugin and skill names that can show up when the variable is unset.

Setting it to `1` goes the other way and adds detail to OpenTelemetry traces and logs, including tool input arguments, MCP server names, user-authored workflow names, and raw tool error strings. In project and local settings Claude Code ignores the variable except for off values, so a `1` placed there has no effect.

```bash
export OTEL_LOG_TOOL_DETAILS="0"
claude
```